User input goes in and the whole Assistant response comes back: one component of a deployed Claude support chatbot could work on exactly that pattern. The same component might also stream replies to the client through Server-Sent Events (SSE), use caching to avoid needless API calls, and retain context for users who leave and come back. That component is the HTTP service, produced by putting an API wrapper around the chatbot's code.